Your plugins > Show all on Claude's Plugins page lists what you've already added. Get there in three steps. First, click "Plugins" in the sidebar or go to claude.ai/plugins. Second, open Your plugins > Show all. Third, apply the quick filters to show plugins that contain only skills or only connectors. The page is available on Free, Pro, Max, and Ultra plans, with Team rollout starting November 30, 2026 and Enterprise following.